# Questions and answers about skills in Claude Code

The answers below follow Anthropic's April 7, 2026 guide to subagents in Claude Code.

**What are skills for?**
They give complex multi-step workflows that run repeatedly a reusable interface, so the workflow is written once instead of being described each time.

**Where does a skill live, and how is it run?**
It is defined in `.claude/skills/`. A developer can call it with `/skill-name`, or Claude can load it automatically when a task matches its description.

**Which situations call for one?**
The guide lists three: certain actions get run regularly, different team members need access to the same complex operation, or the team cares about standardizing how certain tasks are performed.

**Why not put the workflow in CLAUDE.md?**
The two differ in scope. CLAUDE.md, the instruction file Claude reads at the start of every conversation, is always loaded and affects every interaction. A skill enters only on demand, through an explicit call or a match between the current task and its description field. Anything that should be within reach but not applied to every prompt is better placed in a skill.

**Is a skill just one markdown file?**
No. It is a directory. Next to `SKILL.md` it can carry templates that Claude fills in, example outputs demonstrating the expected format, or scripts that Claude runs as part of the workflow.

**How does that differ from the older commands format?**
The legacy `.claude/commands/` format was a single flat file, which forced all of the content into the prompt.